A ticketing startup lets its agent issue refunds through a function that the company's own code runs. Viktor notices that no refund call ever waits for approval, although the manager wants to approve each one.

The cause is a default. In Claude Managed Agents (beta, header `managed-agents-2026-04-01`), a custom tool's `permission_policy` defaults to `always_allow`. The server evaluates the policy for each call and puts the decision in `evaluated_permission` on the call's `agent.custom_tool_use` event. `always_allow` allows the call, `always_ask` asks for a `user.tool_confirmation` first, and `auto` judges each call and can allow it, ask or refuse it. Viktor sets the policy in `POST /v1/agents`:

```json
{
  "type": "custom",
  "name": "issue_refund",
  "description": "Refund a ticket order.",
  "input_schema": {"type": "object"},
  "permission_policy": {"type": "always_ask"}
}
```

Under `auto`, a call the server cannot judge evaluates to ask, or for some causes to deny, for example when the organization is out of credits or has reached a spend limit.